Asked to pick a language model for a new data product, a solutions architect wants to see how another company structured the comparison. Matillion, a data integration platform, chose Claude after 18 months of testing across multiple model providers. According to Anthropic's case study, Matillion's evaluation framework measured three capabilities. The first was understanding proprietary domain-specific languages, the second was multi-step reasoning for complex data operations, and the third was making reliable tool-calling decisions. In Matillion's testing, Claude consistently outperformed the other models across all metrics. The case study does not name the Claude versions tested, and the result belongs to Matillion's own framework. The architect can borrow the three criteria as a starting point for her own side-by-side tests.